To grade a CLAUDE.md file out of 100, one rubric splits the score six ways. Two criteria carry 20 points apiece, namely Commands/Workflows and Architecture Clarity, while Non-Obvious Patterns, Conciseness, Currency and Actionability are worth 15 each. This scheme is written down in `references/quality-criteria.md` of the claude-md-improver skill, part of the CLAUDE.md Management plugin kept under `plugins/claude-md-management` in the GitHub repository anthropics/claude-plugins-official.